**Claude Desktop blocked as a packaged app on Windows**

If the Claude Desktop MSIX doesn't work on a managed Windows machine, a default restriction on packaged apps may be responsible. An administrator can lift it by permitting MSIX packages in the rules or by putting Claude Desktop on the list of allowed applications, after first checking the organization's security policies. The rules to inspect are the device's AppLocker policies.